**Built the message, nothing happens yet**

*I have a `question` variable holding a user message that points at my uploaded PDF. I looked on `client.files()` for a way to submit it and found nothing. How do I get Claude's answer in Rust?*

The files client manages the files themselves. The question goes out through a Messages API call in the Anthropic Rust SDK, in three steps: build the request, send it and read the text.

```rust
let question = MessageParam::user([
    DocumentBlockParam::from_file_id(&file.id).into(),
    ContentBlockParam::text("Summarize this report."),
]);
let params = MessageCreateParams::new("claude-opus-5-6", [question], 16000);
println!("{}", client.messages().create(params).await?.text());
```

`MessageCreateParams::new("claude-opus-5-6", [question], 16000)` assembles the request for the model `claude-opus-5-6`. Passing it to `client.messages().create(params).await?` sends it, and calling `.text()` on the response gives you Claude's reply text.